If a new Slack channel matches one of Claude Tag's auto-join patterns and Claude still hasn't joined, check whether Claude is switched off above it. Fresh channels carry no setting, so they take the workspace's, falling back to the **Slack** page's when the workspace sets nothing. Patterns never enable Claude, and no join happens while the covering **Enable Claude Tag** switch is off. Getting replies in that one channel while Claude stays off elsewhere takes the channel's own switch, **Enable Claude Tag in this channel**.